To see a client's balance sheet, trial balance, general ledger, cash flow, or profit and loss, an accountant can simply ask Claude in ordinary words. The same goes for an aging report on accounts receivable (A/R) and accounts payable (A/P), a sales breakdown by customer or product, or a custom report. This plain-language reporting on QuickBooks client books comes from the Intuit Accountant Suite connector.